`display_name` is a read-only String attribute of the `anthropic_beta_rbac_role` data source in the Anthropic Terraform provider. It holds the name of the RBAC (role-based access control) Role. For a built-in role, the value is Anthropic's name for the access that the role grants. A warning comes with the attribute: "Anthropic may change this name, so to keep a lasting reference to a role, store its `id`."

```
display_name  (String)
id            (String)
```